**Configuring the Zoom Video SDK for Windows at startup**

Three kinds of raw data (video, share and audio) each have a memory mode field, and the example in the partner-built Zoom plugin's `video-sdk/windows` skill sets all three to `ZoomVideoSDKRawDataMemoryModeHeap`. It also sets `domain` to `L"https://zoom.us"`, `enableLog` to `true`, and a `logFilePrefix`. The outcome of initialization comes back as `ZoomVideoSDKErrors`. All six fields belong to `ZoomVideoSDKInitParams`.

```cpp
ZoomVideoSDKInitParams init_params;
init_params.videoRawDataMemoryMode = ZoomVideoSDKRawDataMemoryModeHeap;
init_params.shareRawDataMemoryMode = ZoomVideoSDKRawDataMemoryModeHeap;
init_params.audioRawDataMemoryMode = ZoomVideoSDKRawDataMemoryModeHeap;
init_params.domain = L"https://zoom.us";
init_params.enableLog = true;
init_params.logFilePrefix = L"zoom_win_video";
ZoomVideoSDKErrors err = video_sdk_obj->initialize(init_params);
```